# Upgrade diary: a Ruby app with a proxy and an AWS client

**Morning.** I moved our app to the Anthropic Ruby SDK release for Claude API version `2026-10-21`. The API key now travels as `Authorization: Bearer <key>`, and our proxy still reads `x-api-key`. A middleware, which is a lambda that can rewrite each request, moves the key back:

```ruby
send_x_api_key = lambda do |req, nxt|
  next nxt.call(req) unless req.headers["authorization"] == "Bearer #{api_key}"
  nxt.call(req.with(headers: {**req.headers.except("authorization"), "x-api-key" => api_key}))
end

client = Anthropic::Client.new(api_key: api_key, middleware: send_x_api_key)
```

**Late morning.** The same trick does not carry over to `Anthropic::AWSClient`, which has no `middleware:` argument. For that client the lambda goes with every request, as `request_options: {middleware: send_x_api_key}`.

**Afternoon.** One job uses a different key for a single call. The override now belongs in `"authorization"`, not `"x-api-key"`:

```ruby
extra_headers: {"authorization" => "Bearer #{other_key}"}
```

I passed the equivalents to the teams on other stacks. PHP sets `Authorization` to `"Bearer {$otherKey}"` in `extraHeaders`, and TypeScript sets `Authorization` to `Bearer ` plus the other key in the request's `headers`.

**Evening.** The last item was code that stripped `x-api-key` so that a request carried only an authentication token. Renaming the header would have been wrong, because the token uses `Authorization` and would be removed. I deleted the code and made the token the client's one credential by passing `auth_token:`. Leaving it to the environment would have failed: this host sets both `ANTHROPIC_API_KEY` and `ANTHROPIC_AUTH_TOKEN`, and with nothing passed in code the client uses the key. The same rule holds for the Python, TypeScript, Go, and PHP SDKs.